# Worked example: asking users for an endpoint and a token in a Claude Code plugin

A plugin calls a team API and needs two values from each user: an endpoint and an authentication token. The `userConfig` key in the manifest, `plugin.json`, fits this need. Claude Code prompts for the declared values when the plugin is enabled, which saves users from editing `settings.json` themselves.

```json
{
  "userConfig": {
    "api_endpoint": {
      "type": "string",
      "title": "API endpoint",
      "description": "Your team's API endpoint"
    },
    "api_token": {
      "type": "string",
      "title": "API token",
      "description": "API authentication token",
      "sensitive": true
    }
  }
}
```

**The keys.** Both `api_endpoint` and `api_token` are valid because a key may contain letters, digits and underscores and may not begin with a digit. A key such as `2nd_endpoint` breaks that rule.

**The required fields.** Every option carries three. The `type` is `string`, `number`, `boolean`, `directory` or `file`. The `title` labels the field in the configuration dialog, and the `description` is the help text beneath it. Each option is a strict object, so an unknown key fails validation.

**The token.** Because `sensitive` is `true`, Claude Code masks what the user types and keeps the value in its credential store instead of `settings.json`.

**What the user sees later.** On Claude Code v2.1.269 or later, the options of enabled plugins appear as rows in the `/config` panel. Here `api_endpoint` gets a row and `api_token` doesn't, since `sensitive` options are excluded. Options marked `multiple`, which hold a list of strings, are excluded as well.